# Reading the result of `requestDisplayMode` in an MCP App

An MCP App shows its UI in Claude as a view, which is one rendered instance of that UI. On the web and in Claude Desktop, a view appears inline in the conversation, in a side panel next to the conversation, or full screen. Claude reports the display mode `inline` for the first place and `fullscreen` for the other two. The side panel isn't available in every organization or conversation.

A view's script asks to move by calling `requestDisplayMode` on the `App` object from the MCP Apps SDK (`@modelcontextprotocol/ext-apps`). The SDK sends a `ui/request-display-mode` request, and the promise resolves with the mode that Claude set. A refusal resolves too, so a resolved promise doesn't show that the view moved. The script learns the outcome by comparing the returned `mode` with the requested one, as this TypeScript does:

```ts
expandButton.addEventListener("click", async () => {
  const { mode } = await app.requestDisplayMode({ mode: "fullscreen" });
  console.log(mode === "fullscreen" ? "granted" : `refused, still ${mode}`);
});
```

Four outcomes are worth knowing:

- **Claude grants `fullscreen`.** The returned `mode` is `fullscreen`. The view moves, and afterward it receives host context changes that carry the new `displayMode` and size.
- **Claude refuses.** The returned `mode` is the one that the view already had, and the view stays where it is.
- **The view is already in the side panel and requests `fullscreen`.** The returned `mode` is `fullscreen`, and the view remains in the side panel. A matching value here involves no movement.
- **The value isn't defined by the SDK.** The SDK defines `inline`, `fullscreen` and `pip`. A value such as `sidebar` returns no `mode`, and the promise rejects with an invalid params error.